Around `x: 400, y: 700` is where a bottom-right signature typically falls on a US Letter page when an image annotation is positioned in Anthropic's PDF Viewer plugin. Those values are counted from the page's top-left corner, which serves as the coordinate origin. Both the origin and the approximate position are given as a tip in the plugin's `/pdf-viewer:sign` command, in the anthropics/knowledge-work-plugins repository.